**Modifying an agent's HTTPS requests without writing a tool per service**

An operator may want to change the HTTPS requests that a Claude Code or Agent SDK agent sends to arbitrary services, without building an MCP server or custom tool for them. Encrypted traffic can't be altered as it stands, so something in the path must decrypt it, examine or edit it, and encrypt it again before passing it on. Doing so works for any HTTP-based service, though it brings extra certificate management work. The component that performs these steps is a TLS-terminating proxy.